A `TypeError` in structured outputs code can come from the Claude Python SDK itself, in version 1.0 and later, when a schema dictionary is given to a deprecated parameter. The value belongs in `output_config.format` instead. Code being moved to Claude Opus 5.6 is unaffected if it supplies a Pydantic model to `parse()` or `stream()`: the SDK sends that as `output_config`, so neither a rewrite nor a beta header is required. The parameter in both cases is `output_format`.